**Troubleshooting: a Claude response ends with "This part of the response was interrupted before it finished."**

**Symptom.** An agent on the Claude API uses a model that writes progress updates (beta), such as Claude Fable 5.1. These are short notes delivered as `thinking` blocks before tool calls. The last block of one response is a `thinking` block reporting an interruption, or is empty, and no tool call follows it.

**Cause.** The response stopped on `max_tokens`, `model_context_window_exceeded` or `stop_sequence` soon after a tool call or tool result. In that situation the final block can be an update that takes the place of the work left unfinished. Requests with Resumable Messages turned on don't get this block.

**How to recognize it.** The text is fixed for each thinking `display` value:

| `display` | Text of the stand-in block |
|---|---|
| `"updates"` | `This part of the response was interrupted before it finished.` |
| `"summarized"` | `This part of the response was interrupted before it finished.` |
| `"titles"` | The same sentence, then a newline |
| `"omitted"` | Empty |

Because `"omitted"` is the default on models that support progress updates, a request that never set `display` sees only a blank block, like every other update in that response.

**Fix.** Resume the conversation in two steps. First, return the assistant message exactly as it was received, with the stand-in block still in it. Second, append a `user` message holding one `tool_result` for every `tool_use` block that the assistant message contains.